**`registerAppTool` and its UI metadata**

`registerAppTool` is a JavaScript server helper in the MCP Apps SDK, imported from `@modelcontextprotocol/ext-apps/server`. It wraps the MCP SDK's `registerTool` and fills in the UI metadata for a tool that has an MCP App. The developer supplies the URI once, as `_meta: { ui: { resourceUri: DICE_UI } }`, where `DICE_UI` is `'ui://quickstart/dice'`. The helper then writes that URI in two places: under `_meta.ui.resourceUri` and under the legacy flat key `ui/resourceUri`. With `@modelcontextprotocol/ext-apps@1.7.5`, the tool's `tools/list` entry ends like this:

```text
"_meta":{"ui":{"resourceUri":"ui://quickstart/dice"},"ui/resourceUri":"ui://quickstart/dice"}
```